The `/kb-article` skill in Anthropic's customer-support plugin sets two limits on how much text is grouped together in a knowledge base article. Paragraphs stay short, at 2-4 sentences max. Each section holds a single idea, and the skill's instruction for the opposite case is direct: "if a section covers two topics, split it."